Preparing for a call about a construction delay dispute, a lawyer faces emails, meeting notes and change orders that mention the same site visit five times. She needs one clean sequence of what happened and a sense of which dates matter to her side's argument.

The `chronology` skill in the `litigation-legal` plugin, published in Anthropic's claude-for-legal repository, builds that timeline. It extracts dated events from the document sources declared for the matter and from uploads. It de-duplicates them, and then tags each event's significance according to the matter theory, which is recorded in `matter.md`.

```
/litigation-legal:chronology [slug]
```

The same command builds a chronology or updates an existing one. The matter folder keeps the advocacy-facing timeline as `chronology.md`, created on demand. Significance tags are judgment calls, the kind the plugin marks `[SME VERIFY: specific judgment call]` for review by a qualified licensed attorney.